# Worked example: preparing for a review with the Harringtons

Suppose an advisor runs `/pre-meeting`, a skill in Anthropic's Claude for Financial Advisors plugin, for the Harrington household. The steps below show what the skill's instructions call for in this hypothetical run.

**Two contacts match the name.** Claude queries Wealthbox by name and pulls nothing yet. It lists both candidates with name, masked email and account. One has an exact match on the email the advisor supplied, so it is pre-selected as the default, and the advisor must still confirm it. The skill never allows proceeding on a name match alone, since common names produce coincidental matches and the wrong client's data in a prep doc is a privacy incident.

**Tasks are collected twice over.** In Wealthbox the household is itself a contact with its own id. The pull therefore covers the household record's open tasks as well as each person contact's, because contact-only lookups cannot see household-linked tasks.

**The portfolio read has mixed results.** The `source-extract` subagent that queries the portfolio platform gets answers to some calls and an error on another, so it returns `OK`. Its filled fields enter the doc as returned and are never marked pending. The fees field comes back marked "— not available ([connector] returned an error: …)", and the doc shows it as "— pending [connector]" with the error quoted, since an error reveals nothing about what the connector holds.

**A benchmark figure needs care.** The block includes a bare benchmark field returned for a position. It may be a real return for an asset-class index, so Claude names what it is measured against or writes "— pending assigned benchmark". A performance report stating the Harringtons' benchmark would let the return be shown as theirs.